mcp-proxy and cloudflared are the two core containers of the Anthropic MCP tunnel stack built by the mcp-tunnels plugin's `/create-docker-mcp-tunnel` command. mcp-proxy is Anthropic's proxy. It terminates the inner TLS handshake with a certificate the user controls, validates upstream IPs, and routes by hostname. cloudflared is the tunnel agent: it opens an outbound-only connection to the Anthropic tunnel edge and shares the network namespace of the proxy.